Attorney-client privilege protection, according to the CIO FAQ in Anthropic's Claude for legal adoption roadmap, rests on access control and data handling. Connectors in Claude Cowork honor the access controls already configured in a firm's DMS (document management system) or matter management system. Anthropic does not train on customer data, and Enterprise plans support custom retention. Firms that work with privileged content typically add their own policies on which matters and document types can be processed.